**Which connectors does the claude-for-legal IP plugin include out of the box, and where are they set?**

There are five, all configured in the `ip-legal` plugin's `.mcp.json` file. Solve Intelligence handles patent and non-patent literature search, SEP technical standards, prior art and claim analysis. CourtListener provides U.S. court opinions, PACER dockets and citation verification. Descrybe offers primary law research by concept or wording, citation treatment and quoted-language verification. The last two are workplace tools: Slack, for searching messages, reading channels and finding discussions, and Google Drive, for searching, reading and fetching documents. The plugin is part of Anthropic's claude-for-legal GitHub repository.